**Q: If I rerun `/privacy-legal:cold-start-interview`, it starts from question one and wipes my profile, doesn't it?**

It doesn't. The skill in Anthropic's privacy-legal plugin (claude-for-legal) first reads the practice profile at `~/.claude/plugins/config/claude-for-legal/privacy-legal/CLAUDE.md` and acts on its state:

- If the file is missing, the interview starts.
- If it contains `<!-- SETUP PAUSED AT: -->`, Claude is to greet you and offer to resume from that section.
- If it has `[PLACEHOLDER]` markers but no pause comment, the template was never completed, so the offer is to start fresh or resume where the placeholders begin.
- If it is fully populated, the plugin counts as configured, and the interview is skipped unless you pass `--redo`.

With a populated file and no `--redo`, the skill requires confirmation before overwriting.